**Worked example: reading usage after a server-side fallback**

A request sent to `claude-fable-5` with server-side fallback (beta, header `server-side-fallback-2026-07-01`) was refused, and the Claude API retried it on a second model. The response's usage looks like this, with `FALLBACK_MODEL_ID` standing in for the model that answered:

```json
{
  "usage": {
    "input_tokens": 412,
    "output_tokens": 264,
    "iterations": [
      {
        "type": "message",
        "model": "claude-fable-5",
        "input_tokens": 535,
        "output_tokens": 0,
        "cache_read_input_tokens": 0,
        "cache_creation_input_tokens": 0
      },
      {
        "type": "fallback_message",
        "model": "FALLBACK_MODEL_ID",
        "input_tokens": 412,
        "output_tokens": 264,
        "cache_read_input_tokens": 0,
        "cache_creation_input_tokens": 0
      }
    ]
  }
}
```

Start with the top level. The 412 input and 264 output tokens equal the numbers in the `fallback_message` entry, because top-level `usage` covers only the attempt that produced the returned message. It does not show 947 input tokens, since counts from different models are never summed there.

Next, read `usage.iterations`, which records every attempt. Each entry gives its `type`, its `model` and four token counts. The first entry, of type `message`, shows that `claude-fable-5` took 535 input tokens and wrote none.

The second attempt answered, so it is billed at the fallback model's prices. The first attempt needs one more lookup. Declined attempts list their tokens in every case, billed or not, so the 535 settles nothing. Because this attempt declined before any output, it is charged only if its category is among the billed categories. That category is in `trigger.category` on the `fallback` block that comes after the declined attempt. If the category is billed, the 535 tokens are priced at `claude-fable-5` rates.